Marta volunteers as a moderator for a board game club that talks on Discord. While browsing the Claude marketplace for help with her community posts, she finds a plugin with "Discord" in its name and wonders whether it is an official Discord product, because she wants to describe it accurately to the other moderators.

It is not official. Discord Messages Skills by Automations.app is a set of independent writing skills that Automations.app developed for use with Discord. Its listing states: "Not affiliated with, sponsored by, or endorsed by Discord." The name tells Marta where the writing is meant to be used, and the "by Automations.app" part tells her who made it. She can tell her fellow moderators that the developer is Automations.app and that the listing has an "Add to Claude" link for getting it.